A Claude Managed Agents cost estimate at Anthropic's published rates adds three terms:

```text
input tokens × input rate per million / 1,000,000
+ output tokens × output rate per million / 1,000,000
+ running hours × $0.08 USD
```

Take Claude Opus 5.6, priced at $4 for input and $20 for output per million tokens. One hour with 50,000 input tokens and 15,000 output tokens, none of them cached, gives $0.20 + $0.30 + $0.08, or $0.58 USD.